Fatima is a technical writer preparing onboarding notes for a research lab's engineers. She has a Terraform output full of limit entries and needs to explain which part of the Anthropic platform each one governs.

The answer sits in `items.group` of the `anthropic_workspace_rate_limits` data source, in the Anthropic Terraform provider (public beta). That attribute identifies the rate-limit group an entry's limits apply to, and it has one read-only nested attribute per group type. `batch` is the Message Batches API, and `files` is the Files API. `model_group` stands for a family of models. `skills` is the Skills API, `token_count` is the Token Count API, and `web_search` is the Messages API web search tool.

```hcl
data "anthropic_workspace_rate_limits" "lab" {
  workspace_id = var.workspace_id
}

output "groups" {
  value = [for i in data.anthropic_workspace_rate_limits.lab.items : i.group]
}
```